**The `max_tokens: 1` request as an input meter (Claude API)**

A `max_tokens: 1` request is an ordinary Claude API model call with output capped at one token, used to read how many input tokens a request bills. It is the workaround for requests that include server tools, such as tool search, because the token-counting endpoint rejects server tools.

```
max_tokens: 1
```

Send the real request with that cap and read the billed input from the response's usage. The call is tiny, but it is a paid model call.